**Q: Could you give concrete examples of basic science that's strong on just one dimension, as the bio-research plugin sees it?**

The Optimization Function Selection skill in Anthropic's bio-research plugin scores basic science on generality and on how much was learned, and it gives a contrasting pair.

The ribosome stalling complex is rated high generality, medium learning. It updates understanding of translation, a fundamental process, and scores well because translation is universal.

The Oxytricha germ-line nucleus is rated medium generality, high learning. Its genomic acrobatics may not be common to other organisms, but the elegant mapping scores highly on how much was learned. The skill adds that this work may yield tools for genome editing, which it counts as a bonus.